"Seven security projects for defenders to start now" is an article by Anthropic Cybersecurity Lead Michael Moore, published by Anthropic on December 18, 2026. It lays out seven longer-term projects that security teams should begin now so that they keep hardening against AI-enabled attacks. The piece belongs to the series "Giving defenders the advantage," whose first post covered six steps defenders can take right away to find and close security gaps, most of them within a team's reach in days or weeks.